Clarify is a CRM (customer relationship management) integration that appears in the plugins section of the Claude marketplace, at claude.com/marketplace/plugins/clarify. Its listing carries the tagline "Query your CRM. Create records. Ask anything." The plugin lets a user connect Clarify to Claude and then work with the CRM using natural language.